**Which Reclaim.ai tools touch calendar events in Claude? Exact names, please.**

The Reclaim.ai listing in the Claude marketplace includes these event-related tool names:

```
add_event
cancel_event
reschedule_event
change_rsvp
get_event_details
add_video_conference
```

Two more tools, get_pending_changes and apply_changes, appear in the same list. Their names line up with the listing's statement that all calendar changes are drafted for the user to review, with an option to see the optimized schedule before applying it. Judging by the names, the six event tools cover creating, cancelling and moving events, changing a reply to an invitation, reading an event's details, and attaching a video conference. The listing gives the tool names without parameters or individual descriptions.